**Q: We've run plenty of vendor reviews, so I'll ask the usual question. With Anthropic's Enterprise Frontier Safeguards, my understanding is that data lives in our own cloud environment. Correct?**

That matches what Anthropic announced. Its Claude changelog entry of September 1, 2026 said that Enterprise Frontier Safeguards (EFS), once ready, will store data "in cloud infrastructure you control," meaning infrastructure controlled by the customer. This was a statement about the planned offering, since EFS had not begun rolling out on that date and was due to start later in fall 2026. The same entry said EFS will pair the privacy of zero data retention with safeguards for detecting misuse.